**Q: I'd like to avoid launching a whole paid eval only to find my key is wrong. Does the single-agent-loop-kit support-desk example have a smaller live test?**

It does. Before the full run, the support-desk runbook in anthropics/single-agent-loop-kit makes two paid calls under the variant name `probe`, one on a light task and one on a heavy task:

```bash
python3 evals/run_eval.py --variant probe --only t08
python3 evals/run_eval.py --variant probe --only t09
```

`t08` is the light task and `t09` is the heavy one. These two calls prove that the credential and the model work, and they supply the first real token counts. The kit's `estimate.py` script then uses the probe to estimate the tokens for the full baseline run.